**App permission prompt in computer use**

The app permission prompt appears in a Claude Desktop Code tab session the first time Claude needs to use an app through computer use, the feature that lets it control the screen. It has two choices, **Allow for this session** and **Deny**, and it shows what level of control Claude gets for that app. Apps with broad reach carry an extra warning so that the user knows what approval grants. Examples are terminals, Finder or File Explorer, and System Settings or Settings.